**How to fill the common OCSF attributes for a Compliance API Security posture activity**

Some attributes apply to every Security posture activity from Anthropic's Compliance API when it is converted to the Open Cybersecurity Schema Framework (OCSF) 1.6.0, an open schema for security events. This Python function handles identifiers, timestamps and severity. Here `stored_at_ms` is the moment you stored the activity, in milliseconds since the Unix epoch.

```python
from datetime import datetime, timedelta, timezone

EPOCH = datetime(1970, 1, 1, tzinfo=timezone.utc)

def common_attributes(activity, stored_at_ms):
    event = {
        "severity_id": 1,
        "metadata": {"logged_time": stored_at_ms},
        "unmapped": {},
    }
    copies = [
        ("id", "metadata", "uid"),
        ("type", "metadata", "event_code"),
        ("created_at", "metadata", "original_time"),
        ("organization_uuid", "metadata", "tenant_uid"),
        ("organization_id", "unmapped", "organization_id"),
    ]
    for field, parent, attribute in copies:
        if activity.get(field) is not None:
            event[parent][attribute] = activity[field]
    if activity.get("created_at") is not None:
        created = datetime.fromisoformat(
            activity["created_at"].replace("Z", "+00:00"))
        event["time"] = (created - EPOCH) // timedelta(milliseconds=1)
    return event
```

1. Copy the identifiers without altering them. Note that the two organization fields part ways: `organization_uuid` becomes `metadata.tenant_uid`, and `organization_id` goes under `unmapped`.
2. Use `created_at` twice. The RFC 3339 string stays intact in `metadata.original_time`, and `time` holds it as epoch milliseconds, truncated to a whole number.
3. Fix `severity_id` at `1` (Informational). Priority belongs to the detection rule that raises an alert.
4. Skip the OCSF attribute whenever its field is missing or `null`, as the `is not None` checks do.

The function is a partial mapper: product constants, the actor and class-specific attributes are added separately. Once those are done, place each remaining field that has no OCSF attribute in `unmapped` under its Activity Feed name, even if your handler has never seen that field.